**Reproducing how Claude Code generates an MCP `Authorization` header**

Finding out why a Model Context Protocol (MCP) server refuses a helper-generated credential means matching the environment Claude Code uses. Claude Code picks the working directory, sets certain environment variables, and strips credential variables when the server comes from a project `.mcp.json`, a plugin, or a project agent file. Recreate all of those conditions in your manual run, and confirm that the printed `Authorization` value is one the endpoint accepts. The command to test this way is the server's configured `headersHelper`.